**TinyFish tool reference**

TinyFish, found in the Claude marketplace at claude.com/marketplace/plugins/tinyfish-connector, is a plugin that gives Claude a cloud browser and web agent for searching, reading and operating the live web. It covers browser automation, web scraping, web search and fetch. Its listing names 24 tools, grouped here by subject.

**Search, fetch and automation.** Four tools carry the main work: `search`, `fetch_content`, `run_web_automation` and `run_web_automation_async`.

**Runs and batches.** Three tools manage runs, namely `get_run`, `list_runs` and `cancel_run`. Two more, `batch_status` and `batch_cancel`, manage batches.

**Monitors.** A monitor in TinyFish is a recurring check for changes, and eight tools deal with monitors, making this the largest group:

- `create_monitor`
- `get_monitor`
- `list_monitors`
- `update_monitor`
- `run_monitor`
- `pause_monitor`
- `resume_monitor`
- `cancel_monitor`

**Browser sessions.** Cloud browser sessions are managed through `create_browser_session`, `list_browser_sessions` and `close_browser_session`.

**Remaining tools.** The plugin also offers `get_search_usage`, `list_fetch_usage`, `get_wallet` and `guide_next_step`.

The names show a few patterns. Runs, monitors and browser sessions each have a listing tool (`list_runs`, `list_monitors`, `list_browser_sessions`). Runs, batches and monitors each have a cancel tool (`cancel_run`, `batch_cancel`, `cancel_monitor`), while a browser session is closed with `close_browser_session`. Only monitors have tools named for pausing and resuming.